**Onboarding a team: which steps fit Terraform**

Setting up a new team in a Claude organization mixes two kinds of work. Inviting people, handling Developer API keys, and pulling usage reports call for direct requests to the Admin API. The workspace itself, its members, service accounts, and federation rules can be declared with the Anthropic Terraform provider, as can encryption keys and OpenTelemetry destinations. The provider's types for these objects also call the Admin API, and they are known as organization resources.